An accounting connector imports a spreadsheet from Claude and posts each row to the ledger. Running the import twice would double every entry, and the server has several instances.

For Claude's file transfers (the experimental MCP extension `io.modelcontextprotocol/files`), the guard is `requestState`, the string that the server issues on an upload's first call and Claude returns on the second. When a tool is unsafe to run twice, the server marks `requestState` as used in one atomic write to storage that all instances share. This happens after the file checks and before the tool runs. The mark stays until `requestState` expires, and if another call used it first, the server returns JSON-RPC error `-32602`.

If the string holds sealed contents, the server marks a random ID that it sealed inside them, because another string can decode to the same contents. Breaking changes to the extension are expected.